**Budget removal is one-way**

Budget removal in Claude Managed Agents (beta) is a session update with `"budget": null`, and it permanently takes away the session's hard spend ceiling. A session whose budget has been removed cannot be given a new one. This matches how budgets attach in the first place: only at session creation, with a 400 error for any attempt to add one to an existing session that has none. When the session should remain capped, change the budget's `max_list_cost` instead of removing it.